**Q: We have a pile of existing draft-07 JSON Schemas. Can we use them in MCP without rewriting, and how do we mark them?**

Declare the dialect with a `$schema` field. In the Model Context Protocol (MCP) specification 2026-07-28, a schema MAY include `$schema` to specify a dialect other than the default, JSON Schema 2020-12:

```json
{
  "$schema": "http://json-schema.org/draft-07/schema#",
  "type": "object",
  "properties": {
    "name": { "type": "string" },
    "age": { "type": "integer", "minimum": 0 }
  },
  "required": ["name"]
}
```

Without that field, the schema is treated as 2020-12. Only 2020-12 support is mandatory, so check whether the other implementation supports draft-07; implementations SHOULD document their additional dialects. One that doesn't support the declared dialect MUST return an appropriate error saying so. 2020-12 remains the RECOMMENDED dialect.